**Where the routines calendar went in Claude Code on the web**

Anyone looking for the calendar view of routines on claude.ai/code after September 14, 2026 would not have found it, because version 2.1.271 took it away. Routine cards in a two-column layout, each showing run status, appeared in the redesign, along with tabs labeled Yours and Templates. The redesigned page was the Routines page of Claude Code on the web.